A knitting-pattern helper contains a small home-made routine that hashes the system prompt, the tool list and the history on every turn, then compares the hashes to see which part shifted. Its author would gladly delete the routine but assumes a server-side version must keep full copies of each prompt.

Cache diagnostics on the Messages API does the comparison without such copies. When a request includes the `diagnostics` object, the API stores a fingerprint, which is a lightweight record holding only cryptographic hashes and token-count estimates. Anthropic does not store the raw text of the prompts or of Claude's outputs for this feature, and the fingerprints serve no other purpose.

To replace the routine, send `"previous_message_id": null` inside `diagnostics` on the first turn and the previous response's `id` on each later turn. The response then names the first divergence: model, system prompt, tools or message history.